A loop that logs the ID of every resource on a Claude Managed Agents session has one exception to allow for: memory stores appear in the list without an ID. The Ruby code below fetches the list through the beta API and prints the ID and type of everything else. The guard compares against a Symbol rather than a string, and that Symbol is `:memory_store`.

```ruby
listed = client.beta.sessions.resources.list(session.id)
listed.data.each { |entry| puts "#{entry.id} #{entry.type}" unless entry.type == :memory_store }
```